A developer of a podcast show-notes generator, sold to audio studios, wrote a smoke test for his Vertex AI integration. It sends a Claude request tagged with a studio's customer ID and passes if a normal answer comes back. The test is green, and he takes that to mean the tagging is right.

That conclusion doesn't follow. The tag is a user profile ID, the `uprof_` value that attributes a request to an end customer. On Amazon Bedrock and Vertex AI, a successful response doesn't confirm that the ID matches an existing profile, so his test shows only that the request went through.

Correctness has to come from his own setup. He stores the exact ID returned by `POST /v1/user_profiles` on each studio's customer record, sends that stored value, and makes sure his Google Cloud project is linked to the organization where the profiles were created.